**My results log has no attempt counter. Must my hillclimb adapter invent one before writing `state.json`?**

It doesn't have to. The `rep` field on a `RepResult`, the record for one run of a variant on one case in hillclimb schema v2, is optional. When you omit it, the value defaults to the entry's position in the `RepResult[]` array. Numbering is 0-based, so the first entry is rep 0, the second is rep 1, and so on. Arrays in `state.json` preserve order, which means the order you write them in is the numbering you get. These two arrays describe the same reps:

```json
[{ "scores": { "pass": 1 } }, { "scores": { "pass": 0 } }]
```

```json
[{ "rep": 0, "scores": { "pass": 1 } }, { "rep": 1, "scores": { "pass": 0 } }]
```